**Requests blocked by a gateway operator's cap**

When Claude Code traffic goes through a Claude apps gateway, the operator of that gateway can set a spend cap on you. Once your spending reaches it, the gateway refuses further requests until the operator increases the cap or, for any cap higher than $0, until the cap resets. Claude Code reports this situation with a message in lowercase, `spend limit reached`, for example `spend limit reached · resets Nov 30, 4pm (America/Los_Angeles)`.